**Checking what an email plugin includes**

Before recommending an email and meeting assistant to colleagues, Kwame, an office administrator at a veterinary clinic, wants a precise inventory of what it adds to Claude. A one-line description isn't enough for the comparison sheet he is filling in.

The Claude marketplace listing for Fyxer, a plugin that searches a user's inbox and drafts replies in the user's voice, gives him that inventory. It names eight tools:

- `search_context`
- `find_recordings`
- `search_meetings`
- `get_recording`
- `get_meeting`
- `get_transcript`
- `draft_email`
- `resolve_person`

Kwame copies all eight names into his sheet. Beside them he records what the listing says Fyxer lets users do: ask questions across inbox and meeting notes, pull up meeting summaries and transcripts, and get a reply drafted from a description of what they want to say.